So that a new conversation summary does not force Claude's system prompt to be re-cached, a Python request needs three pieces: the compaction beta, the edit that switches on threshold compaction, and a system prompt written as text blocks with an ephemeral breakpoint at its end. In the Anthropic Python SDK these are the `betas`, `context_management` and `system` arguments of `client.beta.messages.create`.

```python
client = anthropic.Anthropic()
system = [
    {
        "type": "text",
        "text": "You are a helpful coding assistant...",
        "cache_control": {"type": "ephemeral"},
    }
]
response = client.beta.messages.create(
    betas=["compact-2026-01-12"],
    model="claude-opus-5-6",
    max_tokens=16000,
    system=system,
    messages=[{"role": "user", "content": "Help me build a web scraper"}],
    context_management={"edits": [{"type": "compact_20260112"}]},
)
```